Every time freelance web developer Amara types `claude` in PowerShell on her home Windows PC, she gets a `SecurityError` saying `claude.ps1` cannot be loaded because `running scripts is disabled on this system`. She installed Claude Code through npm and wants to keep typing the plain `claude` and `npm` commands.

The block comes from PowerShell's execution policy, which is refusing the `.ps1` launcher scripts that npm creates for its commands. One fix is to change that policy for her own account so that locally created scripts may run:

```powershell
Set-ExecutionPolicy -ExecutionPolicy RemoteSigned -Scope CurrentUser
```

With `RemoteSigned` set at the `CurrentUser` scope, she retries the command that failed. The same fix applies when the error names `npm.ps1` while installing Claude Code through npm.